Before a TypeScript or JavaScript project sends its first request to the Claude API, it can add a client library that provides convenient access to that API. A project written in TypeScript should first check its TypeScript version, since support begins at 5.0. The library to add is the Anthropic TypeScript SDK, which npm installs under the package name `@anthropic-ai/sdk`:

```bash
npm install @anthropic-ai/sdk
```